"Is this a bug?" asks the developer of a dog-grooming booking app. Old drafts of the agent's notes were supposed to last about a month, yet the note on one poodle's preferred haircut, last touched five months ago, still shows its earlier draft.

Nothing is broken. Claude Managed Agents memory stores (beta) record each mutation as a memory version and keep it for 30 days after it's written. The recent versions of a live memory, meaning one that hasn't been deleted, are exempt from that window and are always kept. When a memory changes infrequently, its recent versions can be months old, so its history might extend well past 30 days. Versions outside that exemption might be deleted once 30 days pass, so the app should export versions through the API if it needs them longer.